godot-game-design is one of two components included in the Godot Game Design plugin from the Claude marketplace. Its description names three situations in which to use it. One is when someone wants a game, a mechanic or a script made with Godot or GDScript. Another is when someone asks how to do or fix something in a Godot project. The third is when someone pastes GDScript or a Godot error. The description adds that cases involving C# or an add-on are covered as well.